**`stop_reason.event_ids` when reconnecting to a Managed Agents session**

`stop_reason.event_ids` is a field on the `session.status_idle` event in Claude Managed Agents. When a client reconnects to a paused session, this field on the latest such event lists the calls to answer, such as custom tool calls that your application handles. One limit applies: with async tools, the latest idle event might not list a call that is waiting.